`roles/claude.admin` (Claude Admin) is the broadest of the three predefined IAM roles for Claude Models on Google Cloud (Anthropic managed). It includes everything in `roles/claude.user`, which covers the permissions on workspace resources. On top of that it holds the permissions that are checked on the Anthropic organization, with `externalKeys.*` and `usageAnalytics.list` as examples.